**Should my Safety Case schema reject unknown keys?**

*I'm validating Enterprise Frontier Safeguards case files strictly. Safe to freeze the field list?*

Leave room for more, since a later `schema_version` can add fields. In Enterprise Frontier Safeguards (beta on Claude Platform), Anthropic writes each Safety Case to `review-cases/<id>.json`. A version 1 file has these top-level fields (`transcripts` is emptied here for brevity):

```json
{
  "schema_version": 1,
  "id": "rvc_01Hq3Zt8KpWv5NcR2yLbXs7D",
  "status": { "type": "open" },
  "created_at": "2026-11-23T18:42:07Z",
  "updated_at": "2026-11-23T18:42:07Z",
  "workspace_id": "wrkspc_01AbCdEfGhJkLmNpQrStUvWx",
  "policy_categories": ["cyber"],
  "enforcement_action": null,
  "transcripts": [],
  "derived_data_object_keys": []
}
```

Both timestamps are in UTC. `derived_data_object_keys` lists the object keys of any extra files that Anthropic adds about the Safety Case, and it's an empty list when there are none.